**Q: How do I control whether prompts and replies show up in Cowork's telemetry?**

Use the content capture settings, which choose what content Cowork's OpenTelemetry events carry in addition to metadata. There are five categories in the full list. Three of them are:

- `userPrompts`: user prompt text
- `assistantResponses`: model response text
- `toolDetails`: the arguments a tool was called with, plus related details such as a failed tool's error text

One exception is worth knowing before you choose. On Claude Desktop version 1.17377 or later, events that carry user prompt text also carry model response text by default, even when content capture doesn't include `assistantResponses`. Monitoring is available on Team and Enterprise plans, and the optional **Content capture** field is in **Organization settings > Data and privacy**.